**"We couldn't find an organization for that email."**

This Claude for Government sign-in error means that the domain of the email address is not a verified domain of any active tenant. Everyone sees it until Anthropic finishes setting up the tenant. To fix it, a tenant administrator verifies the domain under **Domains** on the Identity and access page. If no administrator can sign in, contact your Anthropic representative.